Added Docker Compose hosts in a Claude Enterprise MCP tunnel can stay after the host that supplies their certificate is removed, but one must take over its role. That host receives the contents of the departing host's `data/` directory, leaving out `connect-token` and preserving owner and mode. Transfer copies get deleted, while the `data/` backup is retained. Next the daily renewal moves over, and finally both containers are created again on it. This step, moving the certificate authority (CA), makes it the new first host.